A dispatcher for a regional bakery sends delivery trucks out before dawn in winter. What she needs is weather as it relates to roads and to the routes her drivers take, and she would also like a map. She wonders whether a general weather add-on for Claude goes that far.

The Vaisala Xweather plugin in the Claude marketplace lists two road weather tools and one map tool among its 21. The road tools are `xweather_get_roadweather` and `xweather_get_roadweather_routes`, the second of which adds `routes` to the name. In both, `roadweather` is written as a single word with no underscore. The map tool is `xweather_get_raster_maps`.

According to its listing, the plugin is designed to support operational decisions based on observed and forecast conditions, and sending out trucks is one such decision. She adds it through the listing's "Add to Claude" link.